A growth marketer at a kitchenware brand asks different questions on different days: Amazon sales on Monday, LinkedIn leads on Tuesday, Bing keywords on Wednesday. He wants to know whether one Claude plugin handles each platform on its own terms.

Windsor.ai for Paid Media includes per-platform skills, each meant for analyzing and managing one platform's ads through Windsor.ai:

- `amazon-ads`: Amazon Ads, covering Sponsored Products, Sponsored Brands and Sponsored Display.
- `chatgpt-ads`: ChatGPT Ads, also called OpenAI Ads.
- `facebook-ads`: Meta Ads on Facebook and Instagram placements.
- `google-ads`: Google Ads.
- `linkedin-ads`: LinkedIn Ads.
- `microsoft-ads`: Microsoft Advertising, or Bing Ads.

Each skill's description says to use it when the user asks about that platform's ads. His Monday question fits `amazon-ads`, Tuesday's fits `linkedin-ads`, and Wednesday's fits `microsoft-ads`.